**Security review question: on the setup token route for an MCP tunnel, where does the CA private key end up, and who can see it?**

It ends up inside the cluster. When you install the Claude Enterprise MCP tunnel chart with Helm using the "Setup token" certificate option, the setup component runs first. It writes its certificate authority (CA) and the proxy's server certificate to a Kubernetes Secret called `mcp-tunnel`. Anyone with permission to read Secrets in that namespace can therefore read the CA key. The setup component registers the CA with an Owner's setup token through the tunnel certificate API, which is in beta. If the CA key has to stay out of the deployment, "Your own server certificate" is the option that fits, and then issuing and renewing the certificate becomes your job.